**Does the analyzing-financial-statements cookbook skill only do profitability and valuation numbers? That was my impression.**

No, its scope is wider than those two. The analyzing-financial-statements skill in Anthropic's claude-cookbooks repository lists six categories of measures, and it both calculates and interprets them. Profitability ratios and valuation ratios are two of the six. The other four are liquidity ratios, leverage ratios, efficiency ratios and per-share metrics. Each category names its own measures: for instance, the current ratio falls under liquidity, debt-to-equity under leverage, asset turnover under efficiency, and EPS under per-share metrics.